`PORT` is the variable to set when the server of the copilot-kit-ag-ui finance assistant quickstart in anthropics/claude-quickstarts hits a port conflict. In dev, a second change is needed: the proxy target in `web/vite.config.ts` points at :8787 and must be updated too. Vite handles its own conflicts by picking the next free port, but the URL it prints then changes.